Free wins before tradeoffs is the fixed sequence for applying Claude API cost changes: prompt caching leads, and effort and model choice, which exchange cost for intelligence, wait until the end. A lever's size does not move it within that sequence. Size is shown in a separate ordering, supported by evidence from the spend profile, and that ordering is the ranked shortlist, sorted by savings ceiling.